**Image formats for MCP prompt icons**

PNG and JPEG are the formats that every icon-rendering Model Context Protocol (MCP) client MUST handle under specification 2026-07-28, with the MIME types `image/png`, `image/jpeg` and `image/jpg`. WebP (`image/webp`) and SVG (`image/svg+xml`) are at the SHOULD level, and SVG, though scalable, calls for security precautions. These requirements apply only to clients that support rendering icons. A server attaches sized images to a prompt for display in a user interface through the optional `icons` field of `Prompt`.

```ts
icons?: Icon[];
```